`strict` is an optional boolean on a custom tool definition (`BetaTool`) in the Claude beta Messages API. When it is `true`, schema validation is guaranteed on tool names and inputs. It sits in the same object as the tool's `name` and its `input_schema`, the JSON schema that defines the shape of the input the tool accepts.

```json
{
  "name": "get_weather",
  "input_schema": {
    "type": "object",
    "properties": {"city": {"type": "string"}},
    "required": ["city"]
  },
  "strict": true
}
```